**Is it true that a lot of the health facility data the International Rescue Committee works with starts out on paper?**

It is, according to Kristy Crabtree, the IRC's global lead of technology for programs. She told Anthropic that electricity issues, connectivity issues and a lack of resourcing, especially in sub-Saharan Africa, mean data often goes into a register. A register is a paper notebook holding a health facility's aggregate numbers. Her sample entry was: "We served four children in the zero-to-two age group with malnutrition treatment." IRC staff then go into the facility and transfer the information to Excel. Crabtree called the process very manual and said staff don't have time to develop unique visualizations for each site on a regular, recurring basis.